One subagent in a laundromat chain's repair dispatcher has gone idle after running out of retries, leaving two machine-status lookups unanswered. The chain's C# client has just reconnected, and the developer wonders whether to reply to both for tidiness.

No reply is needed. In Claude Managed Agents with async tools (beta, header `managed-agents-2026-04-01`), a client drops every call made by an idle thread whose latest `session.thread_status_idle` event has `retries_exhausted`. The server closes those calls when the thread next runs.

To apply the rule to the right thread, match the idle event by its thread identifier. C# and Go call it `SessionThreadID`. The base name is `session_thread_id`, Java uses `sessionThreadId`, and PHP uses `sessionThreadID`. Two conditions must both hold: the thread is idle, and the event examined is that thread's latest one.